Claude Opus 5.5 follows instructions precisely across every stage of a session that maps your understanding and builds lessons from the gaps. The stages are the diagnostic conversation, where Claude asks questions to locate your specific misconception; the construction of three artifacts, namely an interactive lesson, a workbook and a concept map; and any follow-up prompts. A requirement given in the first message still applies when the workbook is being built and when you later ask for more.